To see Claude API usage and billing in dollars, in tokens, or split by API key, a developer opens the Developer Console. Two tabs there present these breakdowns, one named Usage and the other named Cost. Anthropic introduced the pair on June 27, 2024, giving developers a view of both usage and billing inside the console.